**Claude Tag and the earlier Claude in Slack: identity and sessions**

Claude Tag is the second generation of the Claude app in Slack. It uses one agent identity, meaning the service accounts Claude acts with, backed by org-level service credentials. Each thread gets one persistent session that is shared. The earlier Claude in Slack, labeled Legacy and now retired, had each user link their own claude.ai account and spawned sessions per request.